Migrating a large codebase to a new framework, an agent tracks how much of its allotted work is left and passes the updated figure along with each call. Everything runs until the agent summarizes its history; then both the summary request and the calls after it come back with 400 errors.

The allotment is a task budget, and the running figure is `output_config.task_budget.remaining`. On-demand compaction (beta, header `compact-2026-09-04`) rejects that value in two places: on the request that sets `compaction`, and on any later request whose `messages` carry the returned `compaction` block.

The agent should omit `remaining` from the compaction request and from every request that carries the block. The SDK tool runner forwards a task budget unchanged when it compacts, so a runner must be set up with `remaining` unset, or its compaction request returns the same 400 error.